**Same endpoint, two needs: a leaderboard of API keys by Claude token use, and a day-by-day trend. What switches between those shapes?**

`time_bucket_width` does, and it has no default. Leave it out of a call to the beta `GET /v1/organizations/analytics/usage` endpoint and each combination of `group_by[]` values comes back as one row that covers the whole range. With `group_by[]=api_key_id`, that is your leaderboard: one total per key.

Set it to `1m`, `1h` or `1d` and the data is split by time. The trend needs `time_bucket_width=1d`, which also makes `ending_at` required. Empty buckets have no row, so a day without traffic is absent rather than zero, and your chart code has to fill that gap. `/v1/organizations/analytics/cost` follows the same rules.